**Why Claude Code may refuse to disable a plugin**

Turning off a plugin that another enabled plugin relies on was blocked starting May 15, 2026, when Claude Code 2.1.143 added plugin dependency enforcement. The refusal came from `claude plugin disable` and included a disable-chain hint that could be copied and pasted. Enforcement also worked in the other direction: switching a plugin on forced its transitive dependencies on too, which was the new behavior of `claude plugin enable`.